Enabling context awareness on the Claude API takes no action, because there is nothing to enable. The feature, which lets Claude Sonnet 4.5 and Claude Haiku 4.5 track their remaining context window, works through tags that the API injects by itself. For example, the system prompt of every request to these two models receives the total window size:

```xml
<budget:token_budget>200000</budget:token_budget>
```

Developers never send such tags themselves. The API delivers them to Claude Sonnet 4.5 and Claude Haiku 4.5 only, and no other model receives them.